**How `disableRemoteControl` combines across Claude Code settings scopes**

`disableRemoteControl`, the Claude Code setting that turns off Remote Control, has its own rule when settings files disagree. On Claude Code v2.1.339 or later, `true` in any scope (user, project, local, or managed) takes effect even if a higher scope sets `false`. A `false` is therefore not a guarantee: Remote Control stays available only as long as no other settings source turns it off.